A `KeyError` waits inside the dictionary lookup that a developer at a solar installer uses to route calls from Anthropic, and his startup check also raises an alarm unless every kind of call has been seen.

Inference hooks (Claude Enterprise organizations only) distinguish their events by the body's top-level `type` field: `"prompt"`, `"tool_call"` or `"file"`. An AI security server, the HTTPS service that returns verdicts, has two uncertainties to cover. An organization can receive some frames and not others: tool call frames need **Validate tool calls** on, and file frames need **Check files** on. A `type` value may also be unrecognized, and it must be handled gracefully. In Python, with the server's own handler functions:

```python
handlers = {"prompt": on_prompt, "tool_call": on_tool_call, "file": on_file}
handler = handlers.get(body.get("type"), on_unrecognized)
verdict = handler(body)
```

The alarm for missing kinds should go.